**`Claude Code did not run this` during a /ship or /steward watch**

In Claude Code, `Claude Code did not run this` and `Not run · permission denied` report a refused step. They appear during a watch, the ongoing work that Claude does on a pull request after `/ship` reviews a change or after you type `/steward`. Claude attempted something, and either a limit on the watch or one of your own rules or hooks stopped it. The same text also shows up when the watch had already ended. When Claude writes about "the fence", it means the watch's limits.